# Questions and answers: using Google Drive with Claude

**Do I have to connect Google Drive in every conversation?**
No. You connect it a single time in your connector settings. Afterward, you turn the connector on in whichever conversation needs it, and you can pick files for a chat or for a project's knowledge.

**Where does the connection happen?**
Go to the Connectors directory in claude.ai (claude.ai/customize/connectors) and select **Google Drive**. The button may read **Connect**, **Connect to Claude**, or **Add**. Sign in to Google and grant the requested permissions. Success looks like Google Drive sitting in your list of connectors with no **Connect** button. Team and Enterprise members see it only after an Owner has added it for the organization.

**Can I choose a file instead of having Claude search?**
Yes. A file you pick is either attached to the conversation or added to a project's knowledge. The picker lists your Google Docs, Sheets, and Slides.

**My file is a PDF. Can Claude still read it?**
Yes, with the connector turned on in the conversation. Beyond Docs, Sheets, and Slides, Claude can read PDFs; Word, Excel, and PowerPoint files; OpenDocument text, spreadsheet, and presentation files; and PNG and JPEG images. Very large files of any type may come through incomplete.

**Will a file in a project keep up with my edits?**
A Drive file added to a private project's knowledge is available in all of that project's chats, and its content refreshes from Drive periodically when you open the project. Only private projects accept Drive files. A chat attachment behaves differently: it remains the copy made when you picked it.